Describing Claude's structured output with a class instead of a dict spares a call from edits during the `anthropic` Python SDK 1.x upgrade. A Pydantic model handed to `tool_runner()`, `stream()`, `parse()` or non-beta `messages.count_tokens()` keeps working through the same argument, `output_format`. Do not try the class form on `beta.messages.count_tokens()`, which never supported types and has now lost that argument completely.

```python
with client.messages.stream(..., output_format=Order) as stream:  # Order is a class: leave as is
    message = stream.get_final_message()
```